**Five lines of output arrived while a request was in flight. Five blocks?**

*Quick one. Async tool call on the Claude Messages API, still running, and I want Claude to see these lines.*

Use one block. A progress update is a further `tool_result` with `"status": "running"` for a call that hasn't finished, and each update costs a request plus a response from Claude. Sending the lines one at a time would cost five of each.

Collect whatever arrives between requests and send it as a single `tool_result` block in the message after the in-flight response. Five blocks in one message isn't an option either, because a message carries one result per call. Join the text with a line break between the outputs and give the block the `status` of the newest one.